`"xlsx"`, `"docx"`, `"pptx"` and `"pdf"` are names of pre-built Anthropic skills, which cover common document tasks in Claude Managed Agents (beta): Excel, Word, PowerPoint and PDF. To attach one, put its name in the `skill_id` field of an entry in the agent's `skills` array and set that entry's `type` to `"anthropic"`. For a pre-built skill, the name itself serves as the identifier.

```json
"skills": [
  { "type": "anthropic", "skill_id": "docx" },
  { "type": "anthropic", "skill_id": "pdf" }
]
```